**Moving the daily-brief agent to another time zone**

Relocating Anthropic's daily-brief quickstart (a scheduled deployment on Claude Managed Agents) to a different time zone takes two edits, and the README says to make both at once. One governs the dates the agent uses, and it is an instruction in the deployment's first message. The other governs when the cron schedule triggers a run. Both are found in `agents/daily-brief/deployment.md`, the first in the file's body and the second in its `timezone` setting.